Three routine chores come with running a Claude IP allowlist: admitting a new address, clearing out ranges that nobody uses anymore, and checking what the list holds. The first can be urgent, because an office that has relocated to a new IP address stays blocked, while the allowlist is on, until its address is entered. An organization's own systems can handle all three chores through the IP allowlist feature of the Claude Admin API, which is in beta.